You fixed the problem that made claude.ai show "The encryption key couldn’t be added." and want to submit the same customer-managed encryption key (CMEK) again. Your earlier details come back in the dialog box, where the remaining work is the checkbox, then **Continue**, then **Add**, in that order. The button that reopens this dialog box with those details is **Add key**.